A small team behind a bike-shop inventory tool has moved its Claude API work into a new workspace in the Claude Console. Lena's scripts all refer to her saved `ant` CLI sign-in by the name `work`, and she would rather keep that name than rewrite every script around a new one.

The `ant` CLI, Claude Platform's command-line tool, calls that saved name a profile. A profile keeps its workspace for later sign-ins, so moving it takes two steps. She first sets `workspace_id` with `ant profile set`, then runs `ant auth login` again under that profile:

```bash
ant profile set workspace_id wrkspc_01... --profile work
ant auth login --profile work
```

Both steps are needed. The first only records the target in the profile config and leaves existing credentials bound as they were. The second mints a token for the new workspace. Afterward, `ant auth status` confirms the active profile and workspace.